A computer vision researcher wants to run her own analysis on a remote participant's picture, one frame at a time, inside a Windows program. She needs the pixel data itself.

The Zoom Video SDK Windows sample VSDK_getRawVideo captures raw YUV420 frames, a format with separate Y, U and V planes. As the samples guide in the Zoom plugin for Claude shows, a class implements `IZoomVideoSDKRawDataPipeDelegate` and overrides `onRawDataFrameReceived`:

```cpp
class VideoCapture : public IZoomVideoSDKRawDataPipeDelegate {
    void onRawDataFrameReceived(YUVRawDataI420* data) override {
        int width = data->GetStreamWidth();
        int height = data->GetStreamHeight();
        char* yBuffer = data->GetYBuffer();
        char* uBuffer = data->GetUBuffer();
        char* vBuffer = data->GetVBuffer();
        // Process frames...
    }
};
```

`GetStreamWidth()` and `GetStreamHeight()` give the frame size, and the three buffer calls give the planes. Her analysis goes where the comment stands. The sample also demonstrates resolution and rotation handling.